**Q: Our company has a parent and two sister companies. Under the Claude for Legal CLA, who exactly is "You"?**

In the Claude for Legal Individual Contributor License Agreement v2.2, "You" (or "Your") is the copyright owner, or the legal entity authorized by the copyright owner, that is making the agreement with Anthropic, PBC. Legal entities are grouped together. The entity making a Contribution is considered a single Contributor along with every entity that controls it, is controlled by it, or is under common control with it. If your parent controls your company, and your sister companies are under common control with yours, all of them count as one Contributor with you.